**Q: Finance wants a number. What savings should we expect from the 1-hour prompt cache on Claude Opus 5.6 coding agents?**

Anthropic's testing with Claude Opus 5.6 found a cost reduction of about 20–25 percent, and that figure applies to tasks with long commands. Those are the cases where the default 5-minute cache can run out while a command or test is still executing. Don't present the number as a blanket saving across all traffic. Writes to the 1-hour cache are priced higher, so the better duration depends on how your agents actually work. Look at how long their commands run, then choose the cache duration that matches that workload.